**Reading the reply as a plain string**

A hobbyist coder makes his first Claude API call in Python, prints the result, and gets a structured object when he wanted a string to save.

A Messages API response holds its output in `response.content`, a series of blocks that each have a `type`. The Claude Cookbook recipe "Using Haiku as a sub-agent" gets the text by keeping only the blocks whose type is `"text"` and joining them. With Anthropic's Python SDK:

```python
from anthropic import Anthropic

client = Anthropic()
messages = [{"role": "user", "content": [{"type": "text", "text": "Define net sales."}]}]
response = client.messages.create(model="claude-opus-5-5", max_tokens=2048, messages=messages)
text = "".join(block.text for block in response.content if block.type == "text")
```

The recipe uses this same expression for the prompt that Claude Opus 5.5 writes and for the extractions that Claude Haiku 5.5 returns.